# Returning a picture of the tab instead of a file path

A ski-resort dashboard wants Claude to look at a lift-status map on a web page. The developer's first attempt saves a PNG to disk and returns its path.

The `screenshot` method of a custom driver is meant to return the image data itself. In the browser toolset for Claude's browser use tool, in beta in the Anthropic Python and TypeScript SDKs, that method takes a `BetaBrowserScreenshotInput`, whose `tab_id` selects the tab, and returns a `BetaScreenshotResult` with base64 data and a media type. `backend` is the developer's own browser wrapper.

```python
def screenshot(
    self, context: BetaToolsetCallContext, input: BetaBrowserScreenshotInput
) -> BetaScreenshotResult:
    data = self.backend.png_base64(input.tab_id)
    return BetaScreenshotResult(data=data, media_type="image/png")
```

The field is spelled `media_type` in Python and `mediaType` in TypeScript:

```typescript
return { data: await this.backend.pngBase64(input.tab_id), mediaType: "image/png" };
```